The error "applies only to repAction metrics" appears in Common Room analytics when `filters.repMetrics` or `sepDestinations` is passed with a metric that does not accept them. According to the manager-report skill of the Common Room plugin, just two metrics take those filters. One counts actions and is named `actions`; the other counts distinct records and is named `records`. Their groupings can be drawn from month, week, rep, team, segment, sepDestination, repMetric, actionType and recordType, and `repMetrics` narrows which activity they count.